**A thousand pull requests in one migration**

A thousand merged pull requests is what a given code migration at Block might involve, Bradley Axen told Anthropic in October 2026. Axen, who leads AI capabilities at the company, also reported early results on how tokens were divided: the coordinating model spent frontier tokens on difficult planning at the start, after which a larger share of tokens went to smaller worker models, and quality did not fall. The orchestrator in those migrations was Claude Fable 5.